**A rehearsal that became a real cleanup**

A developer at a property management company wrote a small tool that runs on his own computer and lets Claude clean up old tenant records. Its description lists "preview only" as the default for an optional argument, but his code never sets that value. After updating Claude Desktop, a cleanup that he expected to preview ran for real.

His tool is a local MCP (Model Context Protocol) server. Claude Desktop v19.28495.1 (2026-12-15) stopped adding default values for optional arguments that Claude leaves out when it calls local MCP servers, because those added values could clear fields or archive records. A server that only lists a dry run as its default now acts for real. He needs to make the server apply its own defaults, so that a missing argument is treated as a dry run in his code.